About 60 characters and about 155 characters are the two length limits to stay under when auditing a page's HTML metadata. The shorter figure applies to the title tag, which also has to exist, be unique and say what the page is. The longer one applies to the meta description, which has to exist, be unique and read as though a person wrote it. Both come from the per-page checks in the audit checklist of the seo-ai-visibility skill in Anthropic's Small Business plugin.